The example remote MCP servers that Anthropic lists for Claude API developers are third-party services. They give remote access to services and tools through the MCP protocol and are designed to work with the Claude API, where developers reach them through the MCP connector. Anthropic does not own these servers, does not operate them, and does not endorse them. A server's place among the examples carries no endorsement from Anthropic.